**Trimming a payment run without hiding a waiting vendor**

Whenever a bill is held back to protect cash, some vendor is left waiting, and the business owner needs to know that. So if a proposed batch of payments would push the balance under the floor the owner has stated, Claude is instructed to raise the problem ahead of the approval question, offer a trimmed version, and explain what the trimmed version leaves out. An unexplained smaller run is ruled out. The ap-processor skill in Anthropic's Small Business plugin sets this requirement.